The MCP Infrastructure Working Group, which handles shared automation for the Model Context Protocol project, lists two initial deliverables about meetings and communication. It plans to automate meeting setup, calendars, agendas and notifications. It also plans to add Discord notifications and MCP bridge support for important events. Moderation policy and communications policy are not set by this group.